For creating and listing worksheets, Claude has `create_worksheet` and `list_worksheets`, while templates are handled by `create_worksheet_template` and `describe_worksheet_template`. Enrichment involves three tools: `enrich_worksheet`, `get_enrich_status` and `update_enrichment`. Formulas have `add_formula_column` and `read_formula_syntax`, and exporting has `export_worksheet`. All ten are worksheet tools of Rippit, a plugin listed on the Claude marketplace.